# Code review: a maintenance script for a nightly deployment

The script under review manages a nightly scheduled deployment, the Claude Managed Agents beta feature that starts agent sessions on a cron schedule. It uses the Python SDK.

```python
# Stop all agent work before maintenance
client.beta.deployments.pause(deployment.id)

# ... two days of maintenance ...

# Missed nights will run once we resume
client.beta.deployments.unpause(deployment.id)
```

**Comment 1: the first code comment overstates the effect.** `pause` only suppresses scheduled triggers going forward. A session launched by last night's run keeps working, and a call to the `run` endpoint can still start another one.

**Comment 2: the last code comment is wrong.** `unpause` clears `paused_reason` and picks up at the next scheduled occurrence. The skipped nights are never backfilled. If a session is needed right away, ask for one:

```python
client.beta.deployments.unpause(deployment.id)
run = client.beta.deployments.run(deployment.id)
```

The `run` call creates a session immediately, outside the schedule. Its deployment run, the record of the attempt, has `trigger_context.type: "manual"`, which separates it in the history from runs whose trigger type is `"schedule"`.

**Comment 3: pauses are not the only source of gaps.** If session creation is rate-limited on some night, the platform records a `session_rate_limited_error` run straight away and does not retry. The schedule tries again the next night. Any report that assumes one session per night should check for this error type. Rate limits on API calls made inside a session are a separate matter, which the session manages itself.